With three threads running in a budgeted Claude Managed Agents session, up to three model requests, one per thread, can push spend beyond the cap. Each of them began while the consumed list-price total was still under the limit, so each is permitted to finish. If the session uses async tools, open scripts and calls can keep going at the cap and widen the overshoot. This behavior comes from enforcing the session budget as a pre-request gate, a check made before each model request.